Chiara manages build infrastructure at a robotics company and frees idle sessions on her own machines after a set time. One session sat waiting for approval on behalf of a helper's helper, and it was let go with edits still uncommitted. She wants to know why and how to protect such work.

Her setup is the Claude Code self-hosted runner, and the option at work is `--release-idle-session-min`, which releases idle sessions. Claude Code 2.1.349 changed that option to also release a session that waits at a nested subagent's permission prompt. A nested subagent is one started by another subagent. A session paused at that kind of prompt can now be released like other idle ones. The stated precaution is to save uncommitted changes in a `post-session` hook, so Chiara adds one to her runner.